Google Docs Skills - Automations.app is a plugin in the Claude marketplace, made by Automations.app. It contains 12 skills, all of them concerned with Google Docs. According to its marketplace listing, the skills cover briefs, SOPs (standard operating procedures), templates, meeting notes, client reports, tabs, review, sharing, accessibility, and read-only Docs API planning. Two of the skills named in the listing are google-docs-brief-builder and google-docs-client-report.